"Auth Confusion" is the entry in the Zoom plugin's Zoom Apps SDK forum checklist that deals with authentication questions. It lists two common asks: "Do I use OAuth redirects?" and "How does In-Client OAuth work?" The answer pattern that it gives has two parts. The first is to explain In-Client OAuth (PKCE) along with the required scopes. The second is to differentiate In-Client OAuth from REST API OAuth flows. The checklist belongs to the partner-built Zoom plugin for Claude.